**Briefing: Anthropic and NVIDIA on agent security, September 28, 2026**

*What happened.* NVIDIA announced the Open Agent Safety Platform on September 28, 2026. It is an open software platform and reference system design for strengthening AI security. In a post dated the same day, Anthropic said it had collaborated with NVIDIA to bring additional layers of security and control to the agent stack.

*Why Anthropic says it matters.* Anthropic's reasoning starts from a change in how businesses use AI. Companies that once asked AI to answer questions are now deploying agents that handle complex work across business units, use proprietary data and take actions on behalf of users. Improving models give those agents more uses and more access. In Anthropic's words, "The more access an agent has, the more its company needs to control and check what it does."

*What customers get.* Two products are involved: Claude Managed Agents, Anthropic's APIs for building and deploying agents, and NVIDIA OpenShell, NVIDIA's open source software for controlling what an agent can execute and reach. Anthropic names three things that a customer using both can do:

1. Limit what an agent can do.
2. Review what the agent did.
3. Confirm that the limits are in place.

*An example of agents across a business.* Among the Managed Agents customers that Anthropic's post describes is Rakuten, which runs specialist agents in five areas: engineering, product, sales, marketing and finance. According to Anthropic, each of those agents was deployed within a week.